**Q: After my Claude Code conversation got compacted, I wanted Claude to have my skills again. I think running `/reload-skills` is the fix. Have I got that right?**

Yes, that's the right command. `/reload-skills` re-sends the full skill list to Claude, and doing so is how you get skills back after compaction. Claude Code 2.1.299 improved the command so that it says this: `/reload-skills` now tells you that it re-sends the full skill list to Claude. So once a conversation has been compacted and you want the skills back, run `/reload-skills`.